Changing a resource that belongs to an existing Managed Agents session on the Claude API means sending a POST request to a path that ends in the session's ID, the word `resources`, and the resource's ID: `/v1/sessions/{session_id}/resources/{resource_id}`. This operation is part of the beta API, and its name is Update Session Resource.